**Moving a test's extra mod out of `user` in Claude Code**

When you hand inline mods to a Claude Code test through `{ plugins: [...] }`, each one lands at `user` in the order mods run in. That default suits a second mod meant to be allowed or refused by a policy mod loaded as `prepend`. If an inline mod should load at a different place, write that on the mod object itself by adding a `tier` property next to `name` and `register`. The test file is TypeScript, uses `claude-code/testing`, and runs with `claude plugin test`.